A `description` field that serves an Agent Skill well answers two questions: what the Skill does, and when to use it. The second answer names specific triggers or contexts, and the whole text should be specific and include key terms. The field makes Skill discovery possible for Claude, so vague one-liners like the following three should be avoided:

```yaml
description: Helps with documents
```

```yaml
description: Processes data
```

```yaml
description: Does stuff with files
```